Voice mode, Claude's spoken conversation feature, works in many languages beyond English, and support for those non-English languages is in beta. Claude does not detect your language automatically. You therefore either choose the language in settings before you start the conversation or prompt Claude to make the switch.